No ID appears in the Claude API path `GET /v1/organizations/compliance_settings`, and none is needed to retrieve the record. An organization has one such record and only one, so the path alone identifies it. That one-per-organization design is what makes Compliance Settings, which reflect whether the Compliance API is enabled, a singleton resource.